**`compact_*` edits and `compactBeforeNextTurn()` (Anthropic TypeScript SDK)**

A `compact_*` edit in the `context_management` param conflicts with `runner.compactBeforeNextTurn()`, the beta tool runner's method for scheduling a conversation summary under the `compact-2026-09-04` beta. If the runner's `context_management` already contains such an edit, `compactBeforeNextTurn()` throws. The check works in the other order too: calling `setMessagesParams()` to add a `compact_*` edit while a compaction is scheduled also throws.